**Q: If Canva keeps throttling my campaign halfway through, I'm hoping Claude stops and asks me rather than hammering away. Is that how canva-creator is set up?**

Yes. The skill in Anthropic's small-business plugin tells Claude to stop generation immediately, without retrying, on the second `RATE_LIMIT_EXCEEDED` of a session or on any `quota_exceeded` or daily-cap error from Canva.

Claude then reports which posts are generated and which remain, and gives you three options. You can switch to 1 candidate design per remaining calendar row, pause the campaign and resume in 60 minutes when quota refills, or stop generation, work with the existing designs and move on to captions. The skill has Claude wait for your choice and says not to loop on retry.